A C-suite sponsor, in the Claude Code communications kit, is an executive such as a CTO, CIO or SVP Engineering who is lined up before launch to send or co-sign the Claude Code announcement. The kit's executive variant goes out under that person's name and from their account. Launches sent this way consistently see higher open rates and faster first-week activation than the same message from an admin or tooling team. An executive sender also signals a company priority rather than an optional experiment.